Torch Security brings Claude Enterprise under identity governance by way of the Claude Compliance API. It reads the Claude org directory and the activity feed, and correlates every account to a real identity. Its access reviews flag three conditions: out-of-band group grants (those made outside SCIM), orphaned accounts, and dormant access. The integration is read-only and never touches conversation content. The organization's Primary Owner must enable the Compliance API before Torch can be connected.